**Q: Answers from our Claude API extraction tool need to be right, follow our template and stay short. I planned a weighted sum as the eval score. Better idea?**

Keep the three apart. Independent properties each get their own metric, known as atomic checks:

```
{correct, formatted, concise}
```

Compared with one blended number, atomic checks are more reproducible, easier to calibrate and diagnostic. When a prompt edit breaks the template but leaves the answers right, `formatted` drops while `correct` holds, and you know where to look. A blended score would fall without saying why. If an LLM judge (a model that scores outputs) does the grading, prefer a separate judge call per property over one call that rates all three.